**Two teammates disagree on whether Claude Mythos 5.1 supports per-message effort on Bedrock. Who's right?**

Possibly both, since Amazon Bedrock has two model lists for this beta, in which a system message's `output_config` sets `effort`.

- **Claude in Amazon Bedrock:** Claude Fable 5.1, Mythos 5.1 and Opus 5.5.
- **InvokeModel API:** Claude Opus 5.6, Sonnet 5.6, Fable 5.2, Mythos 5.2, Fable 5.1 and Opus 5.5.

Claude Mythos 5.1 appears only on the first list. Claude Fable 5.1 and Claude Opus 5.5 are the two models on both. When you call InvokeModel, put the beta value in the request body's `anthropic_beta` array:

```json
{
  "anthropic_beta": ["mid-conversation-output-config-2026-07-01"]
}
```